Engineers who use an internal code-review assistant report that the "what I'm considering" strip now sits empty during hard reviews, and some calls are cut off while waiting. The assistant reaches the Claude API through LiteLLM and recently moved from Claude Opus 5.5 to Claude Opus 5.6.

That strip was streaming thinking summaries, the summaries of the model's reasoning. Claude Opus 5.6 delivers each summary only after the reasoning ends, so nothing arrives to fill the strip in the meantime. The change affects code coming from Claude Opus 5.5, 5, 4.8, 4.7, 4.6, 4.5 or 4.1, or from Claude Sonnet 5.5 or 5.

Two fixes apply. For the display, the developer shows progress another way or swaps the summaries for thinking titles, which are in beta. For the dropped calls, the developer raises the timeout, a step needed with LiteLLM or any client that waits for text.